**When Claude coordinates a project differently than you want**

Too many updates in a Claude Code project (public beta on Pro, Max, Ultra, Team, and Enterprise plans)? Say "Only post when something finishes or is blocked". If pull requests open too early, say "Don't open a pull request until I've seen the plan". To approve task sessions, called threads, before they begin, use "Propose threads and wait for my go-ahead before starting them", and to keep related work together, "Reuse an existing thread for follow-ups in the same area". Such requests, including how many threads run at once, go in the project conversation and act as instructions, not enforced settings.